**System messages after tool results: whose words belong in them**

A mid-conversation `role: "system"` message on the Claude API speaks for the operator, the developer running the application. During a tool loop it can carry an updated value that originates with that operator, on models that accept such messages. It is a poor place for the end user's words: after tool results, Claude Sonnet 5.5 and Claude Haiku 5.5 can treat those words as a prompt injection and ignore them. Claude Sonnet 5.5 can also disregard the operator's own instructions and reminders when one follows every tool result.

```json
{
  "role": "system",
  "content": "Plan mode is off. You can edit files."
}
```